A host who needs to mute or unmute a user's video in an embedded Zoom meeting passes that user's ID and a boolean to `client.muteVideo`, a method restricted to hosts. Turning video on or off is handled by two other calls in Zoom's Component View (`ZoomMtgEmbedded`): `await client.startVideo()` begins it and `await client.stopVideo()` ends it. The Zoom plugin in anthropics/knowledge-work-plugins attaches the host-only note to `muteVideo` alone.

```javascript
// Mute/unmute user's video (host only)
await client.muteVideo(userId, true);
```